Running a long psychiatric trial with two main outcomes, a principal investigator expects missed appointments, a few extreme readings and patients who stop answering calls. He needs to say in advance what the analysis will do about them. Section 9.4.2 of `FDA-Clinical-Protocol-Template.md`, in the clinical-trial-protocol skill of Anthropic's anthropics/healthcare repository, lists what to cover.

For each primary endpoint, the template asks how missing data will be handled, for example the type of imputation technique, if any, with justification. It also asks for the approach to outliers, nonadherence and participants lost to follow-up. His two outcomes trigger one more requirement: when there is more than one primary endpoint, or more than one analysis of a particular endpoint, the protocol must state the statistical adjustment used for Type I error criteria or give reasons why it was considered unnecessary.